**From a session list to a Claude Code transcript**

Reading what was said in a locally run Claude Code or Cowork session takes a session ID and a request for its messages: `GET /v1/compliance/apps/sessions/local/{session_id}/messages`. Dropping the `/messages` suffix yields the session's metadata instead, and dropping the ID as well yields the organization-wide list of sessions. No new credential is involved, since a current Compliance Access Key with the `read:compliance_user_data` scope is what these calls use. They are the Compliance API's endpoints for sessions on users' machines, which Claude Enterprise organizations received as a beta on August 11, 2026.